**Troubleshooting: "This application is not allowed by your administrator" when installing Claude for Google Workspace**

**Symptom.** On the Google Workspace Marketplace listing for Claude, the install button is greyed out, or an install attempt ends with "This application is not allowed by your administrator." The app in question is Claude for Google Workspace, the beta extension for Pro, Max, Ultra, Team, and Enterprise plans that adds a Claude sidebar to Docs, Sheets, and Slides.

**Cause.** Your organization blocks the app. The message originates with Google rather than Claude. Whether individuals may install the extension, or an organization-wide install is needed, follows from the Workspace admin's Marketplace settings, so changing your Claude plan will not unblock it.

**Who can fix it.** Only a Google Workspace admin can clear the message. Ask for one of these two fixes:

1. **Put Claude on the allowlist.** The admin opens the Google Admin console, goes to Apps, Google Workspace Marketplace apps, Settings, and sets Marketplace access to "Allow users to install and run only allowlisted apps." Claude is then added under Apps list, Allowlist app.
2. **Use admin install.** This route succeeds even when users are still barred from installing apps on their own.

**After the fix.** If the admin chose the allowlist, you still install the extension yourself: open the Claude listing, click "Install," choose your Google account, click "Continue," review the permissions, and click "Allow." If the admin installed it for you, no install is needed. In both cases, reload files that were already open and look under the Extensions menu. The one install covers Docs, Sheets, and Slides together.